Reacting to a lifecycle change in a Claude Managed Agents memory store or environment does not require a polling loop. Webhook coverage for both resources was released on July 22, 2026, in the form of seven event types. Memory store changes come through the three `memory_store.*` types, and environment changes come through the four `environment.*` types.